The first-party Claude API data retention policy applies beyond `api.anthropic.com`. Two cloud offerings share it: Claude Platform on AWS and Claude Models on Google Cloud (Anthropic managed). Anthropic is the data processor on both, and data is retained there under the same policy as on the Claude API. The policy does not extend to Amazon Bedrock or to Claude Models on Google Cloud (Google managed), where the cloud provider processes the data.